Ignored content is a bundled file in an Agent Skill that Claude never accesses. There are two possible explanations: the file might be unnecessary, or the Skill's main instructions might signal it poorly. Overreliance on certain sections is the reverse pattern, in which Claude reads the same bundled file repeatedly. An author who sees that pattern should consider whether the content belongs in `SKILL.md`, the Skill's main instruction file, instead of in a separate file.